**Q: Must I dig up my observability vendor's payload ceiling myself before adding it as a trace destination?**

Not if the vendor is a partner platform and you choose it as the **Provider**. In that case the Claude Console sets the span content limit to a value that the platform accepts. This limit is the maximum amount of content, meaning prompts and responses, that one OpenTelemetry span holds in Full content mode. Partners include Honeycomb, Grafana Cloud, Langfuse and Sentry, among others.

The general default is 0.75 MB per span. You can adjust the value with **Maximum content size in MB**, found under **Advanced** in the **Traces** section when you add the destination. Lower it if a proxy in front of the platform rejects large requests.